**Stripe payout fields used by month-end-prep?**

Four key fields are listed in the settlements reference of month-end-prep, a skill in Anthropic's Small Business plugin. It says Stripe calls its settlements Payouts, and that the Stripe connector returns payout objects plus the balance transactions within each payout. The fields are these:

- `id` is the payout ID.
- `arrival_date` is a Unix timestamp of the bank arrival date.
- `amount` is the net payout in cents, with fees already deducted.
- `status` is the payout's state, and only `paid` is used for reconciliation.

Stripe's value is the lowercase `paid`, whereas the same reference writes Square's equivalent status as the uppercase `PAID`.